Two teams at an insurance brokerage share one job: skip any Claude Tag Bundle credential that their tooling isn't able to update. One team writes PHP and the other writes C#. Both copied the field name `read_only` from a raw JSON response, and neither found a property spelled that way in its SDK.

The Claude Tag API, a beta for Claude Enterprise organizations only, returns this Boolean on each credential, and some SDKs spell it differently:

| Where | Field name |
| --- | --- |
| API response | `read_only` |
| Java, PHP | `readOnly` |
| C#, Go | `ReadOnly` |

The PHP team checks `readOnly` and the C# team checks `ReadOnly`. When the value is `true`, both skip the credential, because an update or delete would return `400` with `credential_read_only`. Those credentials are changed or deleted by people in claude.ai.